A market-research startup wants Claude to look things up online, crunch numbers in code, and connect to outside tool servers without the team hosting any of it. Their stack uses Amazon Bedrock's `bedrock-runtime` endpoint.

These goals rest on features that this endpoint doesn't support. The server-side tools (code execution, web search, web fetch and advisor) are unavailable. So is the agent infrastructure group: Agent Skills, the MCP connector and programmatic tool calling. Claude Managed Agents is not supported either.

Tool use does work on `bedrock-runtime`, including the Bash tool, computer use tool, memory tool and text editor tool, so the team can design around those. Otherwise they can read the Availability section on each missing feature's page to see where it is offered. Claude Platform on AWS is an Anthropic-operated option with typically same-day feature access.